A planetarium kiosk lights one of three buttons to show Claude's guess at an astronomy question, so it needs a single letter and no sentence around it. The kiosk uses `claude-opus-4-5-20251101` (Claude Opus 4.5, deprecated on Anthropic-operated platforms).

A prefill handles this in the Claude Messages API. The developer writes the start of the reply in a final `assistant` message that stops right before the letter, so Claude writes the letter first. In Python:

```python
message = anthropic.Anthropic().messages.create(
    model="claude-opus-4-5-20251101",
    max_tokens=1,
    messages=[
        {"role": "user", "content": "Largest planet? (A) Mars, (B) Venus, (C) Jupiter"},
        {"role": "assistant", "content": "The answer is ("},
    ],
)
```

The returned `text` holds just the letter, such as `C`. The `stop_reason` is `max_tokens`, because the request cuts the response off after one token. Longer answers need a higher `max_tokens`. Only non-retired Claude 4.5 and earlier models accept a prefill, and other models return a 400 error.